**A customer swears nobody on their team has ever received a Linked billing email from Anthropic. Is that possible?**

It is. For Linked billing, a beta feature of Claude Platform, some organizations get no emails at all, and Anthropic makes no guarantee that a given email is sent or delivered.

Your product has two jobs as a result. Whenever you unlink a customer, notify them yourself, whether your back end ends the connection through the API or an Admin of your organization does it in the Console (which sends no email in any case). And show customers in your own product that linking succeeded, without counting on an email to tell them.